The runbook for a newsroom's headline-suggestion tool has one line for export trouble: "network issue, restart the collector." The engineer on rotation wants more precise steps.

The Claude API names the failure when it can't deliver OpenTelemetry spans to a destination, the endpoint configured to receive them. Hover over **Failing** in the Claude Console's **Delivery** column and match the error:

- **TLS failure:** something is wrong with TLS, the endpoint's certificate being one example.
- **Timeout:** the endpoint answered too slowly. It has 5 seconds to complete the TLS handshake and 5 seconds to send the response headers, and a delivery ends after 10 seconds in total, including any resend.
- **Connection failure:** the API was unable to connect to the endpoint.

All three are retried later, a limited number of times. If every delivery fails for 24 hours, the API disables the destination.